**Some of our people work in apps that offer no way to pick a tag. Does their spend drop out of the chat tag report?**

It stays in the report, in the rows with no value. When the Usage and Cost Analytics API (beta header `analytics-usage-cost-2026-08-24`) groups by a chat and session tag with `tags.claude_apps[<key>]`, usage from apps where members can't set tags appears where the `tags.claude_apps` value is `null`. Another kind of usage lands in the same place: usage that occurred in a project but has no project recorded. Both are expected, and they aren't the only contents of those rows, so don't attribute the whole `null` amount to either one.